**`NotificationParams` and `NotificationMetaObject` in MCP**

`NotificationParams` defines the common params for any notification in the Model Context Protocol (MCP) 2026-07-28 schema. Its one field is an optional `_meta` of type `NotificationMetaObject`. That type extends `MetaObject`, the general type for `_meta` contents, so all `MetaObject` key naming rules apply, and it adds one optional notification-specific key, `"io.modelcontextprotocol/subscriptionId"`.

```typescript
interface NotificationParams {
  _meta?: NotificationMetaObject;
}

interface NotificationMetaObject {
  "io.modelcontextprotocol/subscriptionId"?: RequestId;
  [key: string]: unknown;
}
```